**Our exports spell part numbers differently from the ERP. Where does Claude for Manufacturing note the matching fixes we've agreed to?**

They go in the `### Approved normalizations` table of the plant profile template. A normalization is a rule that matches one spelling of an identifier to another, and the table holds one row per rule. Its columns are Rule, Source spelling, Matches, Approved by and Date. The sample shows two rule types, "format drift" and "leading zeros":

```markdown
### Approved normalizations

| Rule | Source spelling | Matches | Approved by | Date |
|---|---|---|---|---|
| format drift | `4471B` | `PN-4471-B` | J. Okafor | 2026-10-13 |
| leading zeros | `451` | `00451` | J. Okafor | 2026-10-13 |
```

The format drift row matches `4471B` to `PN-4471-B`, and the leading zeros row matches `451` to `00451`. The approver and dates are examples.